Rosa, an engineering manager, is drafting an internal policy on which Model Context Protocol (MCP) libraries her teams may adopt. A colleague mentions that a ranking scheme exists, and she wants something she can cite by name.

The document she needs is SEP-1730, "SDKs Tiering System," a Standards Track proposal for MCP created on 2025-10-29 by Inna Harper and Felix Weinberger. It defines three tiers of SDK support, with objective, measurable criteria covering feature support, maintenance commitments and quality standards.

Rosa should cite it with one caveat. SEP-1730 has Final status and is preserved as a historical record of the design as accepted, so protocol changes made after finalization do not appear in it. For authoritative requirements, her policy should point to the current MCP specification and its changelog.